Priya runs internal tooling at a logistics company on Claude Enterprise. A colleague pasted a string starting with `plugin_` into a chat and asked whether she knew which add-on it referred to. She had been scrolling through long lists by eye to match it up.

One call to the Get Plugin endpoint of the Claude API's Plugins API answers her question directly. It retrieves a single Plugin by its ID and returns a Plugin object. The route is:

```
GET /v1/organizations/plugins/{plugin_id}
```

The `plugin_id` path parameter is a string with the prefix `plugin_`, such as `plugin_01JyHfbRkZvD1gW7oTqXc3Ne`, so the value her colleague sent goes straight into the URL. The Plugins API is open to Claude Enterprise organizations only, which covers Priya's company, and she needs an accepted credential such as an Admin API key with the `read:plugins` scope.